**Credentials and local paths in the Zoom plugin's maintenance checklist**

The maintenance checklist of the partner-built Zoom plugin (anthropics/knowledge-work-plugins) is meant for use before merging documentation or skill changes. One item concerns credentials: if an example includes them, it should reference `.env` keys rather than hardcoded values. Another item concerns details tied to one computer: machine-local absolute paths and machine-specific endpoints must never be committed.